**Q: Writing `catch` blocks around my Claude calls in C#. What are the SDK's exception classes called, and what's the import?**

The Anthropic C# SDK groups its exception types in one namespace, `Anthropic.Exceptions`:

```csharp
using Anthropic.Exceptions;
```

Among the types there are `AnthropicApiException`, `AnthropicRateLimitException` and `Anthropic5xxException`. Those three are examples, and the namespace contains further exception types. Watch the spelling of the last one: it's `Anthropic5xxException`, with the digit 5 and two lowercase x characters. This is a separate import from `using Anthropic;`, which provides `AnthropicClient` and the top-level options, so a file that names these exceptions in its `catch` clauses adds the directive above.